**Anatomy of a cease-and-desist letter in the ip-legal plugin**

Anthropic's claude-for-legal GitHub repository contains the ip-legal plugin. Its cease-desist skill drafts demand letters when it is invoked as `/ip-legal:cease-desist --send`, and it gives Claude a structure of 13 parts for the draft.

The letter begins with three formal parts: sender or letterhead and date, recipient block, and Re: line. The Re: line is kept concise and must not reveal privileged strategy. Its template is `Re: Unauthorized use of [MARK] (US Reg. No. [•])`. The fourth part, the opening, identifies the sender, the right, the registration if there is one, and the fact of the letter.

Part five describes the right, and its content depends on the kind of right. A trademark calls for the registration number, class, first-use date and registration status. A copyright calls for the registration number, title, year and a description of the work. Common-law rights call for the first-use date, geographic scope and evidence of acquired distinctiveness.

Part six sets out the infringing conduct specifically: who, what, where, when and the evidence. The legal basis follows as part seven. The demand, part eight, is numbered, specific and proportionate, and the deadline in part nine gives a calendar date and a method of confirmation. Consequences of non-compliance come tenth.

Three parts close the letter. The preservation demand covers documents, communications and metadata related to the accused conduct. The reservation of rights reads "without waiver of any claims or remedies, whether at law or in equity". The signature block names the approver from the practice profile, the configuration file that records the user's enforcement posture and approval matrix.